**Q: Connect token versus setup token on a Claude Enterprise MCP tunnel. I keep mixing them up. What does each one grant?**

A connect token is what a tunnel client connects with, and any client holding it can receive any request for that tunnel. A setup token gives control over certificates: its holder can add or revoke a certificate authority (CA) on the tunnel.

An Owner creates both kinds on the tunnel's page in claude.ai, and each is displayed a single time, so it must be copied right then. The Owner passes the tokens to the deploying engineer through the organization's secrets manager. One prerequisite applies to both: API key creation has to be turned on for the organization, or the Owner can't create them.